**Paying less for a tool list that never changes**

Tool definitions are sent again with every Claude Messages API request, even when they are identical each time. To have the API store them and charge much less for rereading, mark a cache point on the final entry of your tools list, as in this Python line:

```python
TOOLS[-1]["cache_control"] = {"type": "ephemeral"}
```

Everything up to that point, the request's prefix, is stored, which covers all the tools. An edit to even one definition discards the entire cache, and Claude Sonnet 5 silently skips prefixes under 1,024 tokens. The feature behind the `cache_control` field is prompt caching.